Helm reported nothing wrong, yet several earlier settings seem to have vanished from an event-planning company's agent deployment. The engineer runs self-hosted Claude Managed Agents on Kubernetes and had added the alert email settings by writing a new `server` block below the old one in the values file.

When two blocks share a name, Helm keeps the last one, discards the other, and displays no error. That explains both the missing settings and the silence.

On Kubernetes, the email settings belong under `config` inside the `server` block that already exists. The engineer removes the second block and merges its contents into the first, alongside whatever is there:

```yaml
server:
  config:
    mail:
      host: smtp.example.com
      from: cma-server@example.com
      recipients:
        - alerts@example.com
      username: mailer
    console:
      url: https://cma.example.com
```

These values let risk detection send its emails through the SMTP server, with links to `console.url`.